**How an MCP client asks for data by address**

To read data from a Model Context Protocol (MCP) server, a client has to say which data it wants. MCP resources, the server's read-only data endpoints, handle this with addresses in the form of URIs, such as `docs://documents`. The client puts the particular URI in a message, sends it to the server, and receives the matching information in reply. The name of that message is ReadResourceRequest.